**Recipe: interview practice with Claude over several turns, in Rust**

*Goal.* Have Claude pose an interview question, send an answer back, and print the feedback, using the Anthropic Rust SDK (beta).

*Ingredients.* Four names are enough: the client, the request type, the message type and the model type.

```rust
use anthropic::{
    Client,
    types::messages::{MessageCreateParams, MessageParam, Model},
};

#[tokio::main]
async fn main() -> anthropic::Result<()> {
    let client = Client::from_env()?;

    let params = MessageCreateParams::builder()
        .model(Model::ClaudeOpus5_6)
        .max_tokens(1024)
        .system("You are a job interviewer.")
        .messages([MessageParam::user("Ask me your first question.")])
        .build();
    let reply = client.messages().create(&params).await?;
    println!("{}", reply.text());

    let params = params
        .add_message(reply)
        .add_message(MessageParam::user("I led a team of four. How was that answer?"));
    let reply = client.messages().create(&params).await?;
    println!("{}", reply.text());
    Ok(())
}
```

*Method.* Choose the model with a typed value, here `Model::ClaudeOpus5_6`. After the first call, print the question with `text()`. Then grow the history on the built parameters: one `add_message()` call takes the reply just as it came back, and another takes the new user message. Sending `&params` again gives Claude the whole exchange. Each further turn repeats those two additions and one more `create(&params)`.

*Variation.* `text()` covers only the text of a reply. To see other content, such as thinking, loop over the blocks and match on `ContentBlock`, which needs its own import:

```rust
for block in &reply.content {
    match block {
        ContentBlock::Thinking(block) => println!("Thinking: {}", block.thinking),
        ContentBlock::Text(block) => println!("{}", block.text),
        _ => {}
    }
}
```

The final wildcard arm ignores block kinds that the program has no use for.